**Q: What string goes in `betas` for fallback credit, and on which call?**

The string is `fallback-credit-2026-07-01`, and it goes on both calls. Fallback credit is the Claude Messages API beta that returns a token with a refusal so that a retry on another model avoids paying to cache the conversation twice. The first request needs the beta before you know whether it will be refused, and the retry needs it when it redeems the token. In the Python SDK, the argument to `client.beta.messages.create` is the same each time:

```python
betas=["fallback-credit-2026-07-01"]
```

Routing both requests through one shared function keeps the beta from being dropped on either of them.